**I'm new to Claude and on the Free plan. Every month I redo my expense breakdown. Could Claude make me something I use again and again?**

Yes. Work that repeats is a good match for an interactive artifact, a standalone output that Claude builds in a window next to the chat. You have it made once and then reuse it. Dashboards, weekly trackers and interactive pages are available on every plan, Free included. Try: "Build an interactive dashboard that lets me input monthly expenses and see a breakdown."

Where you find it later depends on your plan. On Free, the artifact stays with the conversation that created it. On paid plans, it is saved in the Artifacts tab, where you can return to it and keep editing.